**What settings make a self-hosted Claude Managed Agents server use Claude on Google Cloud? Can I omit the region?**

The region is required. To use Claude Models on Google Cloud (Google managed), put this in the server's settings file:

```yaml
inference:
  provider: vertex
  region: us-east5
  project_id: my-project
  #model_id_overrides:
  #  claude-haiku-4-5: claude-haiku-4-5@20251001
```

* `region` is a location of Google Cloud's Agent Platform that offers the models you use, such as `us-east5`, or the value `global`.
* `project_id` is the project that the calls are made in and billed to.
* `model_id_overrides` is optional. Uncomment it when your account has a model under a different ID from the one that the server sends. The commented example maps the Claude API ID `claude-haiku-4-5` to `claude-haiku-4-5@20251001`.